**Q: I'm used to pointing Claude Code at a different provider with environment variables. I exported them in my shell and tried the app's Settings too, but the Code tab in our third-party Claude Desktop deployment ignores them. What am I missing?**

They're ignored on purpose. Claude Desktop v2.9939.2 (2026-09-24) changed third-party (3P) Code tab sessions to ignore every Claude Code provider-selection environment variable, whether it is set in your own environment or in the app's Settings. Most of them were already ignored before, and this release covered the rest. The managed configuration alone selects the inference provider. To use a different provider, ask your administrator, because the change has to be made in that configuration.